**The Data filter under Published artifacts**

Published artifacts is a list in Organization settings > Artifacts on Claude Team and Enterprise plans. Setting its Type filter to Data shows an admin every shared Claude Data artifact, each with its owner and visibility. Claude Data artifacts come from the Data template, which builds things like dashboards and data stories from a data warehouse or connected apps.